Five constructor fields configure a TypeScript worker that keeps executing built-in tools for self-hosted Claude Managed Agents: a client authenticated with the environment key, the environment ID, that same key, a working directory, and an abort signal fired on SIGTERM or SIGINT. They go to the beta helper `EnvironmentWorker`, which runs the built-in toolset unless you customize tools.

```typescript
import Anthropic from "@anthropic-ai/sdk";
import { EnvironmentWorker } from "@anthropic-ai/sdk/helpers/beta/environments";

const environmentId = process.env.ANTHROPIC_ENVIRONMENT_ID!;
const environmentKey = process.env.ANTHROPIC_ENVIRONMENT_KEY!;
const ctrl = new AbortController();
process.once("SIGINT", () => ctrl.abort());
process.once("SIGTERM", () => ctrl.abort());
const client = new Anthropic({ authToken: environmentKey });

await new EnvironmentWorker({ client, environmentId, environmentKey, workdir: "/workspace", signal: ctrl.signal }).run();
```